Suppose a user sets up a recurring task in Cowork, changes it a week later, and then deletes it. None of those three actions shows up in the Compliance API's Activity Feed, and no endpoint would have listed the task while it existed. The deletion also takes with it every session started by the task's runs. These gaps apply to Cowork scheduled tasks and equally to Claude Code cloud scheduled tasks, which were formerly known as routines.